**Q: I assumed that once we had the HIPAA-ready configuration, anything we switch on in Claude falls under our BAA. Is that true for Slides and Dashboards?**

No. In an organization with the HIPAA-ready configuration, an owner can turn on Claude Docs, Slides, Design, Dashboards, and Motion in Organization settings > Artifacts after accepting the terms. Turning them on makes these artifact types available, but it doesn't bring them under your business associate agreement (BAA). None of the five is covered, so protected health information (PHI) must stay out of all of them. The same exclusion applies to standalone Claude Design and to the projects and design systems moved from it to Claude.